**What goes into the `anthropic-beta` header for tunnel certificates**

The value `mcp-tunnels-2026-06-22` is always sent in the `anthropic-beta` header when the Anthropic Terraform provider manages a tunnel's CA certificate, and the values configured in the provider-level `betas` go along with it. To add further header values on top of those, a configuration uses the resource's own optional List of String: the `betas` argument of `anthropic_beta_tunnel_certificate`.